**Q: I came across a file called testing-strategy in one of Anthropic's GitHub repos. What is it for?**

That file is a skill in Anthropic's Engineering plugin, found at `engineering/skills/testing-strategy/SKILL.md` in the repository anthropics/knowledge-work-plugins. A skill here is a set of written domain instructions for Claude. This one exists to design test strategies and test plans, and its stated aim is to balance three things: coverage, speed and maintenance.

The Engineering plugin is primarily designed for Cowork, Anthropic's agentic desktop application, and also works in Claude Code. It installs with two commands:

```bash
claude plugin marketplace add anthropics/knowledge-work-plugins
claude plugin install engineering@knowledge-work-plugins
```